Last spring a marketing agency's new copywriter arrived to find no laptop and no email account. The office manager doesn't want a repeat with the next hire and needs a list of jobs to finish before the person walks in.

The `/onboarding` skill in Anthropic's HR plugin (anthropics/knowledge-work-plugins) puts those jobs in a Pre-Start checklist within its output template:

```markdown
### Pre-Start (Before Day 1)
- [ ] Send welcome email with start date, time, and logistics
- [ ] Set up accounts: email, Slack, [tools for role]
- [ ] Order equipment (laptop, monitor, peripherals)
- [ ] Add to team calendar and recurring meetings
- [ ] Assign onboarding buddy: [Suggested person]
- [ ] Prepare desk / remote setup instructions
```

The second and third items address the exact gaps the agency hit. The bracketed parts are placeholders for the tools the role uses and a suggested buddy, and the last item covers both in-office and remote starters.